Austin Ray is quoted as Senior Software Engineer at Ramp in Anthropic's October 6, 2025 article "Optimize code performance quickly." He described how the company took up Claude Code, Anthropic's agentic terminal coding tool: "When we discovered Claude Code, our teams immediately recognized its potential and integrated it into our workflows." The article presents Ramp as a customer that uses the tool to accelerate delivery across hundreds of services.